How long does a stolen key stay dangerous? It keeps working until all authorization servers have dropped it, and in the meantime whoever has it can sign as any agent. That is the signing key behind workload authorization grants (beta) in self-hosted Claude Managed Agents. Before using grants, have a key and issuer that your deployment shares with no other, run the latest release on each server, and point an API client at your server.